A release coordinator scanning the incident list before a launch sees different labels beside each entry. He needs to know which problems are still open.

In Anthropic's oncall-kit, those labels appear when a channel runs the lifecycle sweep, a scheduled routine that periodically checks each open incident for signs it has been abandoned. Incidents in such a channel carry one of four states. `active` and `stale` are both open. `mitigated` means the fix is in and people are still watching, and `resolved` means done; those two count as closed.

`ONBOARD.md` is explicit that only humans close incidents or reopen them, so the Claude on-call agent never marks one closed. For the coordinator's launch check, any incident labeled `active` or `stale` is still open.